**My understanding is that agentforce-generate in the Agentforce ADLC plugin can fix and deploy an existing agent, not only create new ones. Is that right?**

That's correct. Despite its name, the `agentforce-generate` skill in the Agentforce ADLC plugin on the Claude marketplace does seven kinds of work on agents written in Agentforce Agent Script: it builds, modifies, audits, repairs, optimizes, debugs and deploys them. Its listed triggers reflect that breadth. They include a user creating, reviewing or changing `.agent` files, which hold Agent Script, or `aiAuthoringBundle` metadata. Reviewing an existing `.agent` file therefore falls under this skill just as much as writing a new one does.